`error.details.error_code` holds the error code when an Admin API sensitive action fails. The value `api_key_sensitive_actions_disabled`, returned with a 403, says that the request was sent with an API key. Send an access token instead, and clear the key from the environment:

```
unset ANTHROPIC_API_KEY
```

Clearing it matters because the SDK and the `ant` CLI send the key when both a key and an access token are set.